The 13.0.0 release of Anthropic's official C# SDK, published on NuGet as `Anthropic`, sends its requests under Claude API version `2026-10-21`. No earlier release of the package does so. Each major version that came before 13 uses a different API version: the one that was current when that major version was released. A .NET application can therefore tell which side of the change it is on by checking the version of `Anthropic` that it has installed.